**If my request to the Zoom plugin is vague, I believe Claude is meant to ask a single clarifying question before it commits to a set of skills. Do I have that right?**

You do. The routing reference for `zoom-general`, the triage skill in the partner-built Zoom plugin in the anthropics/knowledge-work-plugins repository, gives Claude this instruction as its fourth step: "If ambiguous, ask one disambiguation question before locking the chain." The chain is the ordered series of skills chosen for the query, which runs `zoom-general` -> auth -> core product -> events/media. Three details matter in that instruction. It applies on the condition that the query is ambiguous, the number of questions is one, and the question comes before the chain is locked.